**`BetaResponseToolUnion`**

`BetaResponseToolUnion` is the type of the `definition` field on a `tool_definition`, which describes a tool by value inside a `compaction` block's `tool_changes` in the beta Messages API (compact-2026-09-04 beta). The value can be a custom tool definition or a definition for bash, code execution, the browser toolset, computer use, the computer toolset, memory, the text editor, web search, web fetch, advisor, tool search (BM25 or regex), an MCP toolset or the wait tool. It has the form of a `tools` entry, without `cache_control`.